Sofia, a freelance developer, wants Claude Code to keep working until her tests pass instead of ending its turn with a failing suite. She also fears it could get stuck retrying forever.

Anthropic's April 7, 2026 Claude Code subagents guide shows an example Stop hook for this. A hook is a command that runs automatically at a point in Claude Code's lifecycle. When Claude finishes its turn, the Stop event fires and the script `.claude/hooks/check-tests.sh` runs the test suite. If tests fail, the script returns JSON with `decision: "block"` and a `reason`. Claude Code reads that, doesn't let Claude stop, and feeds the reason back into the conversation as an instruction to keep working. A `stop_hook_active` guard at the top prevents infinite loops: if Claude is already continuing because of a previous stop-hook block, the script lets it exit.